An accountant who writes small scripts on a Windows laptop has git stored on the office network share, with a PATH entry pointing to it. After updating Claude Code, he finds that it no longer picks up that copy when it starts git on its own.

Claude Code 2.1.321 changed how it finds programs it starts itself on Windows, such as git. PATH is the list of places searched for programs. Claude Code now skips relative PATH entries, UNC PATH entries (network-style paths), and links onto a network share. His git was reachable only through the share, so it is passed over. He needs git at a PATH entry of a kind that is not skipped. The same release also made Claude Code pick up PATH changes from settings when it looks for these programs.